**Maintainer's notes: making a Ruby wrapper gem compatible with v2 of the Claude SDK**

A gem that wraps the Claude Ruby SDK refers to SDK classes in runtime checks, constants, and type signatures. Version 2 (API version `2026-10-21`) affects all three, because `Anthropic::MessageParam` is now a union of `UserMessageParam`, `AssistantMessageParam`, and `SystemMessageParam`, and `Anthropic::Beta::BetaMessageParam` is likewise a union of its three classes.

*Runtime checks.* An argument guard written with `is_a?(Anthropic::MessageParam)` rejects every message, since the call returns `false`. Matching through `case` or `grep` still succeeds:

```ruby
case message
when Anthropic::MessageParam then message.role
end

typed = messages.grep(Anthropic::MessageParam)
```

*Constants.* Three nested constants were removed. Names that begin with `Beta` are under `Anthropic::Beta`, and the rest are under `Anthropic`.

- `MessageParam::Content` is replaced by `MessageContentParam`, or by `SystemMessageParam::Content` for a system message.
- `BetaMessageParam::Content` is replaced by `BetaMessageContentParam`, or by `BetaSystemMessageParam::Content` for a system message.
- `BetaMessageParam::ClearAt` is replaced by `BetaSystemMessageParam::ClearAt`.

References to the `Role` enum modules can stay.

*Sorbet.* As a type, `Anthropic::MessageParam` no longer accepts an instance. Write `Anthropic::MessageParam::Variants` to mean the three classes, or `BetaMessageParam::Variants` in beta. `MessageParam::OrHash` is gone, and each role class has an `OrHash` of its own.

*RBS.* A value typed `Anthropic::MessageParam` has neither `role` nor `content`. Use the alias `Anthropic::Models::message_param`, or `Anthropic::Models::Beta::beta_message_param` in beta. The `message_param` alias used to describe the hash form of a message and now stands for the union of the three classes, so review existing signatures that mention it.